Nadia, a technical writer, began a Claude Code conversation in a scratch folder while sketching a docs generator. The idea turned into a real project with its own directory, and she wants the conversation listed there whenever she looks for saved work.

The `/cd` command handles this. Claude Code stores sessions, meaning saved conversations, per project directory. Moving a session with `/cd` relocates it to the new directory's project storage. Afterward it appears in that directory's session picker, the list that `claude --resume` opens, so the new directory is where Nadia should look for it. If she is working somewhere else and knows the ID, `claude --resume <session-id>` runs from any directory and can resume a session that moved with `/cd`.